**Direct registration for runners that a `spawn-runner` hook starts**

Getting orchestrated Claude Code self-hosted runners to register with Anthropic directly, bypassing the self-hosted Agent Proxy, takes a setting in two places. Begin by reopening the runners' direct Anthropic API access, which sessions can also use to go around the proxy. Then have the `spawn-runner` hook give every runner it starts the variable `SELF_HOSTED_RUNNER_NO_AGENT_PROXY_SESSION_TOKENS` with the value `1`, and set this flag on the orchestrator itself:

```
--no-agent-proxy-session-tokens
```